**Token's not in `message_stop`. Where did it go?**

*I figured the very last event would hold whatever I need to continue a paused stream. It only has a `type`. Claude API, Resumable Messages beta.*

Look one event earlier. The token arrives in `message_delta`, at `delta.stop_details.resumption.token`, next to `stop_reason`. `message_stop` follows it:

```sse
event: message_delta
data: {"type": "message_delta", "delta": {"stop_reason": "max_tokens", "stop_sequence": null, "stop_details": {"type": "max_tokens", "resumption": {"type": "available", "token": "Er0BCkYIBxgC..."}}}, "usage": {"output_tokens": 32768}}

event: message_stop
data: {"type": "message_stop"}
```

Here the stream paused at `max_tokens`. Capture `stop_details` while you handle `message_delta`, and confirm that `resumption.type` is `available` before reading `token`, because other types exist and new ones can be added.